`AudioRawData` is the object that carries captured audio in the Zoom Video SDK for Linux. Its `GetBuffer()` method returns 16-bit PCM samples. Four further methods give the buffer length, the sample rate, the number of channels and a timestamp. The Zoom plugin's Linux guide in anthropics/knowledge-work-plugins reads them this way:

```cpp
virtual void onMixedAudioRawDataReceived(AudioRawData* data_) override {
    char* buffer = data_->GetBuffer();       // PCM 16-bit
    unsigned int len = data_->GetBufferLen();
    unsigned int sampleRate = data_->GetSampleRate();
    unsigned int channels = data_->GetChannelNum();
    unsigned long long timestamp = data_->GetTimeStamp();
}
```